**Checking an `sshHostCommands` deployment in the environment selector**

After you deploy `sshHostCommands`, the key that lets Claude Desktop users create remote machines, open the environment selector on a test computer and look under **SSH** or **Other machines**. An item named after your entry, such as **Create Dev box**, means users can select it to create a machine and connect. A gray item shows its reason when you hover over it. If there is no item, check where you set the key, that local sessions are on, that `sshHostAllowlist` isn't empty, and that the computer meets the key's version and account requirements.